**How do I change how much Claude asks me for permission while I'm chatting in VS Code?**

Click the mode indicator at the bottom of the prompt box in the Claude Code VS Code extension. It switches the permission mode, which determines what Claude can do in the session without asking you first. The indicator uses friendly labels that correspond to config values:

| Label in VS Code | Config value |
| :- | :- |
| Manual | `default` |
| Accept edits | `acceptEdits` |
| Plan | `plan` |
| Auto | `auto` |
| Bypass permissions | `bypassPermissions` |

You may not see every entry. Auto shows up only when auto mode is available to you, and Bypass permissions is listed only after you turn on the **Allow dangerously skip permissions** toggle in the extension settings.